**Q: I'm new to Claude for Manufacturing. When rfq-to-quote adapts an earlier part's Fusion model, in what order does it make changes, and what does it check?**

On Path B, where a different part's model is the starting point, Claude first saves the prior model as a new document named on this pattern:

```
<inquiry>_L<line>_<part>_R<rev>
```

It confirms that the new document is the active one before the first write. An integrity check follows, in which the copy must list exactly what the prior model held. Claude then applies the parameters, verifies the regeneration, reads the result back and runs the integrity check again. After those steps, it confirms that the prior model's version did not move.